The artifacts counted in an engagement census are the visible traces that scaffold instructions leave in Claude transcripts when the model follows them. Useful ones include plan-file writes, forced reasoning blocks, capped or repeated reads, per-edit suite runs and narration phrases. Each is matched to the instruction that demands it. The prompt's own occurrences of each marker are subtracted so that the count reflects what the model did.